**What skills do I actually walk away with from Claude Academy's AI Fluency for Scientists?**

The course, which is in beta, names three things you should be able to do by the end. First, you can get help analyzing sensitive data without sharing the data itself. Second, you can ask for answers that you are able to check, meaning answers with the code, the assumptions and the sources shown. Third, you can hand off a whole workflow to an AI and test whether you can trust the result. You practice these mostly through exercises in Claude, spread over 40 short lessons aimed at life scientists.